**The `claude` CLI subprocess and inbound traffic**

The `claude` CLI subprocess, which the Claude Agent SDK spawns when your code calls `query()`, does not listen on the network. The SDK talks to it over stdio. To accept inbound traffic in a self-hosted deployment, expose an HTTP or WebSocket port on the container. Your own application handles the client requests that arrive on that port and calls the SDK internally, which makes the application the only entry point for clients.